Chemistry students get lab-report feedback from agents that a university department runs in several environments of self-hosted Claude Managed Agents on Kubernetes. Before swapping in a restored database, the administrator needs to halt whatever manages the sandboxes and clear the sandbox pods.

That component is the dispatcher, the Deployment named `cma-dispatcher`. For each environment, the administrator runs three commands, putting that environment's namespace after `-n` (shown here as `cma`):

```bash
kubectl -n cma scale deployment cma-dispatcher --replicas=0
kubectl -n cma wait --for=delete pod -l anthropic.com/role=dispatcher \
  --field-selector=status.phase=Running --timeout=2m
kubectl -n cma delete pod -l anthropic.com/role=sandbox
```

The first scales the dispatcher to zero, the second waits up to two minutes for its running pods to go, and the third ends the sandbox pods. This is the first step of the swap, ahead of stopping the servers. Automated sync in a tool such as Argo CD should already be off.